A New York company's lawyer learns that a former engineer took notes on its model architecture to a competitor. She needs to know which body of law frames the first assessment.

In trade secret mode, the infringement-triage skill of the ip-legal plugin (Anthropic's claude-for-legal repository) applies two layers. For federal purposes it uses the Defend Trade Secrets Act (18 U.S.C. § 1836 et seq.). For state law it uses the applicable state UTSA, or the state's common-law test in non-UTSA jurisdictions. The skill names New York and Massachusetts among those, so where New York law applies, Claude would use that state's common-law test. She can begin with:

```
/ip-legal:infringement-triage "former engineer took notes on our model architecture to a competitor — possible trade secret?"
```

The result is a list of flags for attorney review, not a finding.